A maximum of 200 epochs and zero weight decay are the settings used to fine-tune an SCVI query model on new single-cell data in scArches mapping. Weight decay is set to zero so that fine-tuning runs with less regularization, and a plot of the `elbo_train` history shows how training went. These values appear in `scarches_mapping.md`, part of the scvi-tools skill in Anthropic's bio-research plugin, as arguments to `query_model.train`.

```python
query_model.train(max_epochs=200, plan_kwargs={"weight_decay": 0.0})

# Check training
query_model.history['elbo_train'].plot()
```